**Nested CLAUDE.md files and `paths:` rules in Claude Code**

Nested CLAUDE.md files in subdirectories and rules with `paths:` frontmatter load on demand, later than the project-root and user-level CLAUDE.md files that Claude Code reads at session start. If you edit one of them before it loads, the edit takes effect. After it loads, its content is part of the conversation history, and a mid-session edit doesn't change that content retroactively.